Prototyping control system software without knowing Python is what a classroom development staff member at Syracuse University set out to do, just a week after the university switched on a new tool. Chief Digital Officer Jeff Rubin offered the story in Anthropic's customer Q&A as evidence that use had spread beyond developers. The staff member began the work by opening a session in Claude Code.